**`session.status_terminated` in Claude Managed Agents**

`session.status_terminated` means that a Claude Managed Agents session has ended and is irreversibly unusable. The event fires on completion or on error, so it is not an error-only signal. Receiving it establishes that the session cannot be used again, but the event type alone does not say whether the session completed its work or ended because something failed.